**Q: No patent counsel yet. Where does `/invention-intake` send a non-lawyer?**

The closing notice that the ip-legal plugin's `/invention-intake` skill (in Anthropic's claude-for-legal repository) adds for non-lawyers fills in one of two starting points when no counsel is engaged yet. One is the contact listed in the practice profile, the configuration that the plugin's cold-start interview writes. The other is the IP referral service of the user's professional regulator. The notice lists those regulators by place: the state bar in the US, the SRA/Bar Standards Board in England & Wales, and the Law Society in Scotland, Northern Ireland, Ireland, Canada or Australia. Users elsewhere are pointed to their jurisdiction's equivalent.